Lab results flow into a new report-formatting tool at a diagnostics company, and its developer would like to reuse the workspace where the company's internal purchasing assistant already has Anthropic's safeguards turned on.

That workspace uses Enterprise Frontier Safeguards (EFS), in beta on Claude Platform on AWS, and the lab results are protected health information (PHI). PHI must not be sent to a workspace that uses EFS: EFS is not a HIPAA-eligible service, and the company's Business Associate Agreement (BAA) doesn't cover it. The report tool belongs in a separate organization with HIPAA readiness turned on. One consequence deserves a check first. HIPAA readiness needs a BAA with Anthropic, and that BAA rules out EFS on two other platforms, which matters if the company uses Claude elsewhere too.